**Q: Does the `/claude-api` command need special flags? I want a starter app on Opus 5.6, and later some prompt cleanup that I approve.**

A: You write plain-language instructions after the command. To build something new with Claude Opus 5.6:

```text
/claude-api build a small app that uses claude-opus-5-6
```

To revise prompts, limited to behavior you confirm:

```text
/claude-api update this project’s prompts for claude-opus-5-6. Only fix behavior that I confirm.
```

The command also handles existing projects. The first line below performs a migration, and the second reports what would break while leaving your code unedited:

```text
/claude-api migrate this project to claude-opus-5-6
/claude-api list what breaks moving to claude-opus-5-6. Don’t edit code.
```